**Q: One of our MCP tools kicks off a job that takes hours, far past the normal tool time limit. Can a Managed Agents session handle that without the agent sitting blocked?**

It can, with an MCP Task. In Claude Managed Agents (beta, header `managed-agents-2026-04-01`), an MCP server can run a call as an MCP Task in a session that has async tools. Such a call can outlast the usual time limit for an MCP tool and can stay open for up to 24 hours.

The agent isn't blocked while the job runs, and it can do other work. The script that made the call receives the result when the MCP Task ends. A job of a few hours fits, while one that needs more than 24 hours exceeds the limit.